**I'm new to this. Do I need to create my own certificate authority before turning on TLS termination in the Claude Code sandbox?**

No. The experimental setting `sandbox.network.tlsTerminate`, which lets the sandbox proxy read HTTPS request contents, is an object whose fields are both optional. An empty object generates an ephemeral certificate authority for the session:

```json
{
  "sandbox": {
    "network": {
      "tlsTerminate": {}
    }
  }
}
```

If you already have a certificate authority you want to use, fill in `caCertPath` and `caKeyPath` inside that object. Each one is a string holding a file path. Put the setting in user or managed settings, because a repository can't enable it.